The file `skills/meeting-sdk/windows/examples/captions-transcription.md` belongs to the Zoom plugin, a partner-built Claude plugin kept under `partner-built/zoom-plugin` in Anthropic's knowledge-work-plugins GitHub repository. Titled "Closed Captions and Live Transcription", it is an example guide for the Windows version of the Zoom Meeting SDK. Its sample code is written in C++ and shows how to implement manual closed captions and automatic live transcription. The plugin as a whole is meant for planning, building and debugging Zoom integrations.